**Q: If I let the SDK run my tools automatically, am I stuck with whatever it sends back to Claude, or can I adjust the output first?**

You can adjust it, provided your SDK supports that. The tool runner, a beta helper in the Claude API SDKs that automates the tool-call loop, allows tool results to be modified before they return to Claude. Two typical reasons are attaching metadata such as `cache_control`, which enables prompt caching on a tool result, and transforming the tool's output.

Support differs by language. Python exposes results through `runner.generate_tool_call_response()` and TypeScript through `runner.generateToolResponse()`. C# doesn't currently support changing results, and Go lets you set `cache_control` only on the inner content blocks, not on the outer `tool_result` block.